A user who has registered an OAuth client on their own, perhaps through a configuration interface that the server hosts, needs somewhere to enter the resulting details in an MCP (Model Context Protocol) client. The client can present a UI for this. Alternatively, its developer can hardcode the client ID, plus client credentials where they apply, for use with that particular authorization server. Both approaches supply static client credentials, an option that MCP revision `2026-07-28` says clients SHOULD support and describes under the name pre-registration.